Tomás runs a remote MCP server whose design studio already renders in Claude. He wants people to launch it from a list of apps and wonders what to change on the server.

He marks the tool as a global entry point, which lets Claude list the MCP App on the Artifacts page. The change is in the tool's `_meta`: add the `openai/ui` key, set it to an object whose `entrypoints` list contains a `global` entry, and keep `ui.resourceUri` in place. In the `tools/list` result, the tool looks like this:

```json
{
  "name": "open_studio",
  "title": "Example Studio",
  "description": "Open Example Studio.",
  "inputSchema": { "type": "object" },
  "_meta": {
    "ui": { "resourceUri": "ui://example/home" },
    "openai/ui": { "entrypoints": [{ "type": "global" }] }
  }
}
```

The mark takes effect only for Verified or custom connectors, in organizations with access, for users who have the unified Claude experience.